`web_fetch`, the Claude API server tool that retrieves webpages and PDFs, is used when a request points at one identifiable page or document. With a supported model such as `claude-opus-5-6`, the simplest case is a URL that already appears in the conversation, including one returned by a previous tool result. A resource that the user merely names, like a product's pricing page or a certain documentation section, also qualifies, but only if the web search tool is enabled in the same request so that Claude can locate the resource before fetching it.